On a train with patchy Wi-Fi, a freelance developer named Greta speaks a prompt to Claude Code and receives `Voice connection failed`. She remembers once chasing that message for an hour, only to find a muted headset, so she starts inspecting her sound settings.

The network is the place to look. Claude Code voice dictation streams audio to Anthropic's servers for transcription, and `Voice connection failed` means the connection failed and the recording never reached the service. The remedy is to check the network and try again.

Greta's memory fits older behavior. Before v2.1.200, a silent microphone could report a connection failure, which pointed people at the network when the input device was at fault. A recording that captures no audio now produces a separate message, `No audio detected from microphone`.